Cleanup code for Claude Managed Agents (beta) has two choices for a session but just one for an agent, which can be archived and never deleted. Removing a session is `DELETE /v1/sessions/{session_id}` (DeleteSession), and archiving it is `POST /v1/sessions/{session_id}/archive` (ArchiveSession). To find candidates, page through `GET /v1/sessions` (ListSessions) and read one session's details with `GET /v1/sessions/{session_id}` (GetSession). The remaining two of the six session endpoints start a session, `POST /v1/sessions` (CreateSession), and change one, `POST /v1/sessions/{session_id}` (UpdateSession).